**Worked Example: One Round of Changes to the Demo Stack**

A developer has deployed a copy of riv2025-long-horizon-coding-agent-demo, the archived Anthropic repository from the AWS re:Invent 2025 demo, with default settings. The AWS CDK stack is named `claude-code-dev`.

She starts from the two CloudWatch alarms that the stack includes, one for CPU and one for memory, each triggered above 90% for 2 periods. The infrastructure README proposes further alarms as needed, for task failures, an unhealthy service and depleted EFS burst credits, and she decides to add one for task failures.

Following the contribution workflow, she compiles the TypeScript with `npm run build`, previews the result with `cdk diff`, and tests in dev before any other environment. The update fails, so she reads the stack's events:

```bash
aws cloudformation describe-stack-events \
  --stack-name claude-code-dev
```

A rollback turns out to be needed:

```bash
aws cloudformation rollback-stack \
  --stack-name claude-code-dev
```

After a corrected deployment she finishes the workflow by documenting the new resources and outputs and updating the cost estimates. She also builds a custom CloudWatch dashboard along the lines the README suggests: ECS CPU and memory utilization, EFS throughput and IOPS, the custom metrics SessionSuccess and SessionDuration, and log insights queries.

With the work done for now, she wants to stop paying for compute without losing the files on EFS. The temporary cleanup does that by scaling the ECS service to zero:

```bash
aws ecs update-service \
  --cluster <ClusterName> \
  --service <ServiceName> \
  --desired-count 0
```